`mcp-client-2026-11-21` and `mcp-client-2025-11-20` are the two beta headers listed for Claude's MCP connector on Claude Platform on AWS and Microsoft Foundry. A Messages API request on either platform needs one of them to connect to remote Model Context Protocol (MCP) servers. The header `mcp-client-2026-09-15` is listed for the Claude API and Claude Models on Google Cloud (Anthropic managed), but not for these two platforms.